In her final semester, a law student has a contracts exam coming from a professor whose old exams she has collected, and the bar exam follows that summer. Evidence is her weakest subject, and she is unsure her essays are organized well.

The `law-student` plugin in Anthropic's Claude for Legal offers three exam-preparation agents. Bar Prep Coach (`/law-student:bar-prep-questions`) gives jurisdiction-aware practice for the MBE (the Multistate Bar Examination) and essays, targeted at weak subjects. IRAC Grader (`/law-student:irac-practice`) grades an essay written in IRAC form (issue, rule, application, conclusion) on structure, issue-spotting, rules and analysis. Exam Forecaster (`/law-student:exam-forecast`) analyzes past exams from the same professor and forecasts likely emphases.

She can give the old contracts exams to Exam Forecaster, submit practice essays to IRAC Grader, and drill evidence with Bar Prep Coach.